**Beta error codes that mention MCP servers**

Two Claude API beta error codes concern MCP (Model Context Protocol) servers. One is `mcp_server_name_invalid`, and the other is `organization_mcp_servers_disabled`. The Claude API's Beta reference gives each code a details object that carries it in an `error_code` field. The object for the server name code is `BetaMCPServerNameInvalidErrorDetails`, and the object for the organization code is `BetaOrganizationMCPServersDisabledErrorDetails`.